**Q: Who needs to be involved in an enterprise Claude Cowork rollout? I was hoping to do it alone.**

Identify the team before you start, because later steps stall if these people aren't looped in early:

- **Primary Owner:** there is one per organization, so confirm who holds the role.
- **DNS admin and identity provider (IdP) admin:** this is already done if you are on Claude Enterprise.
- **Connector owners:** one per data source, such as M365, Slack, and Google Workspace.
- **MDM (mobile device management) admin:** needed if you are deploying centrally.

The Cowork rollout team also includes internal champions, 2–3 per department, as part of your pilot group.